Context editing and the memory tool are two capabilities that Anthropic introduced on the Claude Developer Platform on September 29, 2025, for managing the context of AI agents. Context editing clears stale tool calls and results from the context window, and the memory tool stores information in files outside that window. Anthropic said that with Claude Sonnet 4.5, its latest model at the time, the pair let developers build agents that handle long-running tasks at higher performance without hitting context limits or losing critical information.